**Renaming a term everywhere in one file**

Oluwaseun maintains a configuration file where an old hostname shows up a dozen times. He is reviewing the changes proposed by his Python agent and wants to know whether a given change swaps every copy of the hostname.

In the Claude Agent SDK for Python, replacing text in a file is the job of the `Edit` tool, whose input has four keys. `file_path` is the file to modify and must be an absolute path. `old_string` holds the text being replaced, and `new_string` holds what goes in its place. The optional `replace_all` makes the edit cover all occurrences; it defaults to False.

```python
{
    "file_path": "/srv/app/config/settings.ini",
    "old_string": "db-old.example.com",
    "new_string": "db-new.example.com",
    "replace_all": True,
}
```

An input that omits `replace_all` is not a replace-everywhere edit, so that is the key Oluwaseun checks.